**Q: I use kitty, which is supposed to handle pictures from Claude Code mods. But when I run inside GNU screen, or attach to a background session, I only get dimmed text. Did I misconfigure something?**

This is expected behavior, even in a supported terminal such as kitty 0.28 or later. A mod's `Image` element falls back to its dimmed `alt` text whenever the Claude Code session runs inside GNU screen, regardless of which terminal hosts screen. The same holds for every background session: it shows the `alt` text no matter which terminal you attach from.

Don't set `CLAUDE_CODE_FORCE_TERMINAL_IMAGES` to `1` to work around screen. Inside GNU screen that leaves you with no picture and a box where the `alt` text was.